A workspace's clearance program assignment can be created, updated or removed, and the Claude Compliance API activity feed reports these changes under two types. In either case `program_slug` identifies the program and `workspace_id` identifies the workspace. Creations and updates also state the workspace's opt-in or opt-out choice in `opt_decision`, and they appear as `platform_clearance_workspace_program_request_set`. Removals have no `opt_decision` field and appear as `platform_clearance_workspace_program_request_cleared`. Both types are returned by `GET /v1/compliance/activities`.